`limit` is not a dependable lever against `transcript_page_read_limit_exceeded`, the Claude Compliance API's 400 error code for a transcript page too large to read; lowering it may not avoid the error. After a newest-first (`order=desc`) failure on `GET /v1/compliance/apps/sessions/local/{session_id}/messages`, which serves sessions that run on users' machines, the fix is a new pass through the pages oldest first. Give the client a request timeout of at least 5 minutes for that pass.